**The finished count in the Claude Code footer**

The finished count, such as `← 2 done` for two sessions, appears briefly in the footer of a regular `claude` session when background sessions finish successfully while none wait on your input. The related waiting count, such as `← 2 agents`, briefly changes color when it goes up or down and when a background session finishes successfully. Turning on `prefersReducedMotion` removes both the color change and the `done` count. Screen reader mode hides the `←` hint and its counts. These indicators belong to agent view, which is in research preview.